**Q: I've been burned before: I swap the names and numbers in a word problem, and some teacher note still talks about the old ones. Does Anthropic's lesson plan skill do anything about that?**

The `k12-lesson-plan-creation` skill requires what it calls a consistency sweep after any change to context, numbers or a task. Claude is told to re-read every document and update every sentence that still mentions the old context, names or numbers. When the sweep is finished, no document may reference the replaced content anywhere. The skill names the problem you describe directly, saying that "stale prose is the most common consistency failure."